Anthropic's doc-coauthoring skill, from the anthropics/skills repository, has Claude generate 5-10 numbered clarifying questions based on gaps in the context. This happens once the user signals that the initial info dump (an unorganized sharing of background) is done, or after substantial context has been provided. Claude tells the user they can reply in shorthand, for example "1: yes, 2: see #channel, 3: no because backwards compat", or link to more docs, point to channels to read, or keep info-dumping, whichever is most efficient.